**Why an SSH client path might not take effect**

Two rules can keep an administrator's chosen `ssh` path from applying in Claude Desktop on 3P. First, a path placed only in the MDM profile does nothing when the Admin Console or a bootstrap server supplies the configuration; it has to be set there too. Second, a path from a bootstrap server waits for user approval, except when machine-scoped device management set the server's address, and `trustBootstrapDelivery` overrides that default. No approval is needed for the Enterprise Admin Console, the local configuration file or an MDM profile. Both rules govern the key `sshClientPath`.